Test cases for a real-estate listing writer come with floor plans, brochures and links to neighbourhood pages. The developer wants reviewers to see that material beside each case in a hillclimb eval report, and she has started writing a lookup table that labels every file's type by hand.

The hillclimb state schema (v2) describes such an artifact as an `Attachment` with the shape `{ kind?, ref, alt? }`. Only `ref`, the pointer to the artifact, is needed. `kind` is one of `"image"`, `"svg"`, `"html"`, `"pdf"`, `"json"`, `"text"`, `"code"`, `"file"` or `"url"`, and it is inferred from `ref` when omitted. `alt` is an optional string.

```json
[
  { "ref": "inputs/floorplan.svg", "alt": "Ground floor plan" },
  { "kind": "pdf", "ref": "inputs/brochure.pdf" }
]
```

The first entry relies on inference and the second states its kind, so her lookup table is optional.